**Q: We've set up several Claude surveys. Where can I see which ones are running and how each is doing, all in one place?**

Go to Analytics > Surveys and look at the Surveys table. It lists every survey according to its status, which is Live, Scheduled, or Closed. For each one you also see the audience, the window (the period between its start and end dates), the response count, and the response rate. Opening a survey from there brings up its detailed results. Surveys are in beta for Claude Enterprise plans, and organizations that use customer-managed encryption keys (CMEK) can't use them while the beta is ongoing.